**What's in the ip-legal takedown triage memo, and can I pass it around or attach it to a counter-notice?**

Respond mode of the takedown skill in Anthropic's claude-for-legal ip-legal plugin writes the memo to:

```
<matter-folder>/takedown/inbound/<slug>/triage.md
```

Its template covers the notice, the assessment, the four options, deadlines, and immediate actions (legal hold issued, business impact assessed, matter created in the log, counsel assigned). The memo is marked as attorney-client and/or work-product material, so it should not be forwarded outside the privilege circle or attached to counter-notice submissions without scrubbing. It is also headed "READ FOR TRIAGE, NOT OPINION," since it is an intake scan rather than a legal merit opinion. The recommendation carries the tag `[SME VERIFY: counsel to confirm before executing]`.